Anyone recovering memory notes and chat logs by hand from Dispatch, the retired Claude Cowork feature, should make copies and leave the originals in place, neither moved nor deleted. Raw chat logs sit in folders that begin with `local_ditto_`, and notes sit in `memory`, but the scheduled-task list is usually absent. Both locations are under `agent`, which is reached through the account ID folder and then the organization ID folder within `local-agent-mode-sessions`.